The NPI Registry Connector is a connector for Claude that appears in the Claude marketplace under the name "NPI Registry". It gives Claude access to the US National Provider Identifier (NPI) Registry, a registry of healthcare providers in the United States. Its marketplace listing carries the one-line summary "Access US National Provider Identifier (NPI) Registry" and includes an "Add to Claude" link.